Similar in kind but different enough to add signal: that is the target for a new synthetic test case when a user has already provided sample variable values. The Claude Cookbook's Python notebook asks Claude to study the samples, infer the statistical distribution behind them, and write a fresh case belonging to that same distribution. The prompt itself calls this "a tricky balancing act". This guidance is found only in the with-examples version of the prompt, where the user's samples sit inside `<examples>` tags.